Sundays are busy for a fantasy football app that writes matchup recaps with the Claude API, and the rest of the week is nearly silent. Last Sunday's volume went through cleanly by evening, yet opening at that same volume a week later produces 429 errors.

The app is meeting a ramp limit, the Claude API's cap on how fast an organization's token usage on a model can grow. The limit follows the highest per-minute usage in the recent past, so it comes back down after a period of lower usage. Headroom built up on one game day shouldn't be assumed for the next.

There is a floor. The ramp limit never drops below a starting amount, even when the organization hasn't used the model recently. Each Sunday, the app can begin at a low rate and build up from there.